# File checkpointing in Claude Code

File checkpointing is the mechanism behind the `/rewind` command in Claude Code. While Claude edits files, Claude Code takes snapshots of them, and `/rewind` uses those snapshots to restore the files.

The setting that governs this is `fileCheckpointingEnabled`. It holds a Boolean, and its default is `true`, so someone who never touches it gets snapshots in an interactive terminal session. All four kinds of settings file accept the key: user (`~/.claude/settings.json`), project (`.claude/settings.json`), local (`.claude/settings.local.json`) and the managed settings that an organization deploys.

To give up snapshots in the terminal, write this:

```json
{
  "fileCheckpointingEnabled": false
}
```

With that value, an interactive terminal session takes no snapshots, and `/rewind` has nothing from which to restore files.

Editing JSON is optional. The `/config` menu lists the same setting under the label **Rewind code (checkpoints)**. Flipping that row writes `fileCheckpointingEnabled` to your user settings file.

A second switch exists as an environment variable. `CLAUDE_CODE_DISABLE_FILE_CHECKPOINTING` turns checkpointing off for one session. The two switches do not cancel each other out, because off wins from either side. When the variable disables checkpointing, a `true` in settings does not bring it back. When the key disables it, the variable offers no way to turn it on again. Anyone who finds that `/rewind` can't restore files in the terminal should therefore check both places.